**Does the Allium connector for Claude expose tools for dashboards and for scheduled queries? I assumed it does, including ways to delete them.**

Your assumption holds. The tool list on Allium's Claude marketplace page has three dashboard tools: `read_dashboard`, `search_dashboards`, and `delete_dashboard`. It also has two tools for query schedules: `list_query_schedules` and `delete_query_schedules`. Both groups include a delete tool. These relate to features that the listing describes for working with blockchain analysis results, namely building dashboards and scheduling refreshes.